**Q: What does `Sandbox settings not changed` mean in Claude Code? I picked an option in `/sandbox` and it didn't stick. Where was it even trying to save?**

Claude Code tried to save your change and failed. The `/sandbox` command stores changes to Bash sandboxing settings in `.claude/settings.local.json`, and `Sandbox settings not changed` means that the save to this file didn't go through.

The error message includes a reason, and the reason determines the fix. One that starts with `Invalid JSON syntax in settings file` calls for correcting the JSON in `.claude/settings.local.json`. For any other reason, restart Claude Code in a folder you can write to, or set the `sandbox` keys in `~/.claude/settings.json`.